Ten minutes after launching a job to caption 40,000 scanned photographs with Claude, a museum archive's developer notices that the prompt names the wrong collection. Killing the local script seems pointless, because the work was submitted for asynchronous processing.

The job is a Message Batch, a group of Messages requests sent through the Message Batches API, and that API has a cancel endpoint for any batch that is currently processing. The Python SDK call takes the batch `id` and returns the batch object:

```python
import anthropic

client = anthropic.Anthropic()

MESSAGE_BATCH_ID = "msgbatch_01HkcTjaV5uDC8jWR4ZsDV8d"

message_batch = client.messages.batches.cancel(
    MESSAGE_BATCH_ID,
)
print(message_batch)
```

The `id` comes from the response that created the batch, or from listing batches. The returned object shows a `processing_status` of `canceling`, which changes to `ended` once the cancellation is finalized.